A developer may want users to sign an agreement within an application's own user interface rather than leave for email. Building that involves authenticating against the API, then using code to create the agreement and place its fields. Help with this work comes from a skill in Propper, the e-signature plugin in the Claude marketplace, named embed-signing-in-your-app.